**Some of my Code sessions are missing after I imported my data on a new machine. Why?**

Folder trust is the likely cause. Claude Desktop on third-party (3P) imports a Code session, or a Code scheduled task, only when the new device trusts its folder. If you started a Code session without choosing a folder, it ran in a private folder. The new device normally doesn't trust that private folder, so the import leaves the session out.

Expect a related gap with projects and tasks: the import doesn't connect any folders to them, even after you confirm that the export file is your own.